**Q: I closed my terminal expecting the demo agent to forget everything, but it still loaded my old preference. How do I wipe it?**

Closing the terminal won't clear it. In the Agent SDK workshop's guided demo, a Python briefing agent built on the Claude Agent SDK, memories saved while `ENABLE_MEMORY = True` are kept in a file named `memory_store.json`, so they persist through terminal restarts. You can open that file to see the raw store. There are two ways to reset it: delete `memory_store.json`, or run the reset command:

```bash
./workshop reset
```

After that, re-run `./workshop demo` to watch the agent forget what it had saved.